**How to return a tool result while thinking is on (Claude API, Python SDK)**

A tool call takes two requests: Claude asks for the tool in the first, and you deliver the result in the second. Thinking can run alongside, helping Claude choose a tool and process its output. This example uses Claude Opus 5.6 with adaptive thinking, the mode in which Claude determines when and how much to think.

```python
import anthropic

client = anthropic.Anthropic()

weather_tool = {
    "name": "get_weather",
    "description": "Get the current weather for a location.",
    "input_schema": {
        "type": "object",
        "properties": {"location": {"type": "string", "description": "The city name."}},
        "required": ["location"],
    },
}
question = {"role": "user", "content": "What's the weather in Paris?"}

response = client.messages.create(
    model="claude-opus-5-6",
    max_tokens=16000,
    thinking={"type": "adaptive", "display": "summarized"},
    tools=[weather_tool],
    messages=[question],
)

tool_results = [
    {"type": "tool_result", "tool_use_id": block.id, "content": "Current temperature: 72°F"}
    for block in response.content
    if block.type == "tool_use"
]

continuation = client.messages.create(
    model="claude-opus-5-6",
    max_tokens=16000,
    thinking={"type": "adaptive", "display": "summarized"},
    tools=[weather_tool],
    messages=[
        question,
        {"role": "assistant", "content": response.content},
        {"role": "user", "content": tool_results},
    ],
)
```

1. Build one `tool_result` per `tool_use` block, with `tool_use_id` set to that block's `id`.
2. Repeat the `model`, `thinking` and `tools` values in the second call.
3. Order `messages` as the original question, the assistant response, then a user message carrying the results.

Step 3 passes `response.content` whole. During tool use the API requires the last assistant message's `thinking` blocks back, and an untouched array includes any that exist.

Both calls use `client.messages.create` with no beta header. Interleaved thinking, which is thinking between tool calls, happens automatically under adaptive thinking; the `interleaved-thinking-2025-05-14` header belongs to manual extended thinking.